**Q: I'm on Windows and assumed that if I deny the Bash tool in Claude Code, Claude can always fall back on PowerShell. Now I'm getting a warning at startup. Why?**

That assumption does not always hold. Denying the Bash tool can also turn off the PowerShell tool, and when it does, Claude has no shell tool at all. Claude Code 2.1.287, released October 1, 2026, added a startup warning on Windows for exactly this situation. The warning tells you that your Bash denial has switched off PowerShell as well. If you want Claude to have a shell tool in that session, the place to look is the denial of the Bash tool.